**Q: If my MCP server supports an extension, does it kick in automatically for every client that connects?**

No. Extensions in the Model Context Protocol (MCP) are always opt-in, and they require explicit support from both the client and the server. Support on your side alone is not enough.

An extension is optional functionality beyond the core protocol, and it may be modular, specialized or experimental. In the 2026-07-28 specification, the two sides negotiate extensions through capabilities, and each declares them in a different place. Clients declare their capabilities on each request. Servers declare theirs in their `server/discover` result. Your server should therefore advertise the extension in that result, and the client has to declare its own support on its requests.